Consider an admin on Claude Platform on AWS who attaches a customer-managed key to one workspace. From then on, Anthropic personnel access to covered data is recorded for that workspace, and the recording can't be switched off. Enabling the beta Enterprise Frontier Safeguards (EFS) on a workspace produces the same result. The feature doing the recording is Access Transparency, whose rules differ only in an organization carrying traffic for customers you offer EFS to.